Priya builds claims software for an insurer and runs a Claude Managed Agents session on Amazon Bedrock. She wants her dashboard to show what the agent does as it happens, and she needs the address to connect to.

The beta Stream Events endpoint on Amazon Bedrock fits, because it delivers a session's events as server-sent events. She sends a GET request to this URL:

```
https://bedrock.$AWS_REGION.amazonaws.com/anthropic/v1/sessions/$SESSION_ID/events/stream
```

Two values vary. The AWS region goes into the hostname, between `bedrock.` and `.amazonaws.com`. The session ID goes into the path, after `/anthropic/v1/sessions/` and before `/events/stream`. When Priya writes her event handler, she covers both `user.tool_result` and `agent.tool_result`, since the result of a built-in tool call can arrive as either type.